**I assumed I'd need one integration for the Claude website, a second for the phone app, and a third for Claude Code. Is that right?**

That isn't necessary. A single remote MCP (Model Context Protocol) server, meaning one you host on the internet, is reachable from claude.ai, Claude Desktop, Claude mobile, Cowork, and Claude Code. All five are backed by the same connector infrastructure, so you build and host the server once and people use it as a connector from whichever of those apps they work in. A few details still differ between apps. For example, a server that uses OAuth allows `https://claude.ai/api/mcp/auth_callback` as the redirect for the hosted surfaces and a loopback redirect for Claude Code.